**Undoing a bad plugin release, and what it costs**

When a faulty build of an organization-owned plugin reaches your Claude Enterprise members, you can put an older version back in service, then move to a fixed build later by the same method. The side effect is lasting: selecting a version through the Plugins API pins the plugin, and it can never be unpinned. The request is `POST /v1/organizations/plugins/{plugin_id}`, and the value you change in either direction is `served_version_id`.